`client.Beta.Agents.New()` opens every Claude Managed Agents flow that is provisioned from Go. The method sits in the `Beta` namespace of the Anthropic Go SDK and creates the agent, the persistent object that holds the model, system prompt and tools. It has to run first, since a session is only accepted for an agent that exists already. The session parameters then refer to that agent through its ID:

```go
Agent: anthropic.BetaSessionNewParamsAgentUnion{
    OfString: anthropic.String(agent.ID),
},
```

Here `agent` is the value that the create call returned.